Rafael, a real estate agent, set up several recurring jobs through Dispatch in Claude Cowork some time ago. His daily listings digest has stopped arriving, but his Friday report still shows up. He is about to rebuild everything from scratch.

Those jobs are legacy scheduled tasks, meaning recurring work created in Dispatch, and their fate depends on where they live. Tasks created in Dispatch that are still on the person's computer stop running when Dispatch turns off for the account. Tasks that already moved to the cloud keep running. That fits Rafael's case if the digest stayed local and the report had moved.

He should check his scheduled tasks before setting one up again. He selects **Scheduled** in the left sidebar or under **Explore**, or goes to claude.ai/scheduled-task, sees which tasks still run, and recreates only the digest, so the Friday report isn't duplicated.